**Sharing output styles through Claude Code plugins**

Passing an output style to other people through a plugin, or installing one that way, became possible on November 14, 2025 with Claude Code 2.0.41. It was the second output style addition that week. Three days before, on November 11, 2025, Claude Code 2.0.37 had given output style authors a new frontmatter option with the name `keep-coding-instructions`.